# Decision guide: diagnosing JWKS polling for an Anthropic federation issuer

Anthropic runs a poller that fetches JWKS (JSON Web Key Set) signing keys for federation issuers. The `anthropic_federation_issuers` data source in the Anthropic Terraform provider (public beta) exposes the poller's live state in `poll_status`, which is filled in on both list responses and single-issuer retrieval, archived issuers included.

**Is `poll_status` null?** That is typical in three situations: the issuer uses inline keys and has no polling, the status is temporarily unavailable, or polling has not started yet.

**Is it populated?** Read its three fields. `consecutive_failures` counts fetch failures in a row since the last success. `last_fetched_at` is the time the last successful fetch completed. `next_poll_at` is the time of the next scheduled fetch, and it is null if polling is paused.

**Is `jwks_polling_disabled_at` set?** The poller has paused polling for this issuer after repeated fetch failures, and the upstream JWKS endpoint has to be fixed before polling is re-enabled.

**Which fetch settings apply?** Under `jwks.explicit_url`, `url` is the JWKS endpoint. Under `jwks.discovery`, `discovery_base` is set when the discovery URL differs from `issuer_url`. Each of the two also has `ca_cert_pem`, an optional PEM-format custom CA for TLS verification of the fetch.

**Is the endpoint fixed?** Re-enable polling by sending `jwks_polling_disabled: false` via the issuer update endpoint (POST).

**Are you calling with OAuth?** Check the scopes of the rules that the issuer backs. If any rule has a scope other than `workspace:developer` or `workspace:inference`, an OAuth caller cannot send the field. Use a Console session in that case.